Grouping by API key in Claude's beta Usage and Cost Analytics API can leave a share of traffic tied to no key at all. That share comes from requests where no API key was involved, for example activity in the Claude Console or calls made with a Workload Identity Federation token, and it is marked `api_key_id: null`. For the token-based calls, adding `actor` to the grouping reveals the service account each token acts as:

```text
group_by[]=api_key_id&group_by[]=actor
```